After a product workshop, Sunita has forty action items in a spreadsheet and wants them filed as tickets without retyping each one.

The Jira Cloud REST API, as documented in the `jira-api` skill of Anthropic's anthropics/claude-tag-plugins repository, creates an issue with `POST /rest/api/3/issue` and a `{"fields":{...}}` body. That body holds `project.key`, `issuetype` by name or id, `summary`, and `description` in Atlassian Document Format (ADF), a JSON tree. Other fields include `priority`, `labels`, `assignee.accountId`, `components`, `fixVersions`, `parent.key` and `customfield_NNNNN`. The call returns `{key,id,self}`.

```json
{"fields":{"project":{"key":"PROJ"},"issuetype":{"name":"..."},"summary":"...",
  "description":{"type":"doc","version":1,"content":[
    {"type":"paragraph","content":[{"type":"text","text":"..."}]}]}}}
```

For many issues at once, `POST /rest/api/3/issue/bulk` takes `{"issueUpdates":[{"fields":{...}}, ...]}` and creates up to 50. Sunita's forty items fit in one call.